Under the single-agent-loop skill (anthropics/single-agent-loop-kit, by Anthropic), the person's yes to a next change covers building it and running its agreed evals, once each. It does not cover a rerun or keeping the change, and any follow-up spend such as more reps needs its own yes. Claude does not stop a second time between building and running. It does write one line before the run starts, without waiting for an answer, saying what it exercised with no model (unit tests, an offline run) and what the paid run will be the first to exercise.